# Decision guide: are Claude's document Skills a fit for a finance project?

A developer who needs spreadsheets, slides or PDFs produced from financial data can look to the Claude Cookbook notebook "Claude Skills for financial applications", dated October 15, 2025. Dashboards, portfolio analytics and automated reporting workflows are its subject, all built on Claude's Excel, PowerPoint and PDF skills.

**Does the task match?** Compare the need with what the notebook teaches.

| Need | Matching application of Claude Skills |
|---|---|
| A workbook with calculations and visuals | Excel financial models with formulas and charts |
| Slides for leadership | Executive presentations generated from financial data |
| A view of holdings and their risk | Portfolio analysis tools with risk metrics |
| Reports in several file formats | Automated multi-format reporting pipelines |

**Interface or code?** Claude Creates Files lets Claude make professional financial documents directly in the interface, and the notebook states that it is powered by the very Skills that the API exposes for Excel, PowerPoint and PDF. Someone working in the interface can get documents there. A project that generates them from a program takes the route that the notebook shows, in Python through the beta Messages API.

**Is the environment ready?** The Python route has three requirements: an Anthropic API key must be configured, a virtual environment must be active, and the Anthropic SDK must be version 2.0.0 or later, which `pip install -r requirements.txt` installs. The notebook also expects readers to have finished Notebook 1, Introduction to Skills, and to be able to create and download files.

**What travels with the skills?** Plan for the code execution tool, since the notebook attaches it to each of its Skills requests:

```python
tools=[{"type": "code_execution_20250825", "name": "code_execution"}]
```